Hana does the accounts for a European subsidiary of a Japanese parts maker. Her books say the parent owes one amount, the parent's books show another, and both teams insist their numbers are right.

The reconciliation skill in Anthropic's finance plugin (anthropics/knowledge-work-plugins) lists common causes of differences in intercompany reconciliation, the check that balances between related entities net to zero on consolidation. A transaction may have been recorded by one entity but not the other, which is a timing issue. Each entity may have used a different FX (foreign exchange) rate. An amount may be misclassified between intercompany and third-party. There may be disputed amounts or unapplied payments. The entities may also follow different period-end cut-off practices. Hana can go through these with her counterpart, for instance by comparing the rates each side used and the dates on which each side cut off the period.